`organization_id` is a required setting of the Anthropic Terraform provider (beta) on the Claude API. Only the provider block can set it, so the value is passed through a declared variable, filled by `TF_VAR_organization_id`:

```hcl
variable "organization_id" {
  type = string
}

provider "anthropic" {
  organization_id = var.organization_id
}
```

The ID is the UUID on the Claude Console's Organization settings page. After a login, the Anthropic CLI command `ant auth status` shows it as well.